**My agent was supposed to update a memory store and write a report file. How can I confirm that it did?**

Check the **Resources** tab of the Inspector in the Claude Console session viewer. For a Claude Managed Agents (beta) session, it shows mounted files, repositories, and memory stores at their container paths. For each memory store you see the memories inside and the changes that this session made to them, which settles your first question. For the report, the tab lists the files the agent wrote to `/mnt/session/outputs`, so look for it there if that was the destination. The skills attached to the session's agents appear in the same tab. The viewer is available to Developers and Admins only.